`session.status_terminated`, `session.status_idle`, and `session.error` each call for different handling in a Python loop over a self-hosted Claude Managed Agents session's event stream:

```python
for event in stream:
    match event.type:
        case "session.error":
            error_message = event.error.message if event.error else "unknown"
            print(f"\n[Error: {error_message}]")
        case "session.status_idle":
            if event.stop_reason.type != "requires_action":
                break
        case "session.status_terminated":
            break
```

Termination always ends the loop. Idle ends it except when `stop_reason.type` is `requires_action`, a pause for a tool call. An error gets printed and reading continues, since the server can retry a failed model call and complete the turn.